One analyst in Helen's operations group runs a heavy data analysis job with Claude Code each month and keeps reaching his limit. The rest of the group stays well inside theirs. Helen, who administers Claude Enterprise, is about to raise the number for everyone to stop the interruptions.

A per-member override fits better. In Claude Enterprise, an override is one member's own limit, set individually above or below the group cap, which is the per-member limit the whole group inherits. Overrides exist for specific exceptions like this analyst: he gets the room he needs, and the cap for the rest of the group stays where it is.

Helen sets the override in organization settings. She should also watch the count. If the list of overrides keeps growing, that is a signal those members need a group of their own, not a longer exception list.